A startup founder's Claude Code plugin runs on her laptop, and she asks whether that makes it finished. The `/plugin-dev:create-plugin` workflow in Anthropic's plugin-dev plugin sets quality standards that every component must meet, and being tested in Claude Code is only one of seven.

Each component must follow plugin-dev's patterns and use correct naming conventions. Skills and agents must have strong trigger conditions. Every component must include working examples and be properly documented. It must also be validated with utilities, and the workflow uses scripts such as `validate-agent.sh`, `validate-hook-schema.sh` and `test-hook.sh` for that purpose. The seventh standard is that the component has been tested in Claude Code.

The standards apply component by component. If the founder's agent lacks working examples, it falls short even when her skills meet all seven.